**Q: New telemetry and status line fields in Claude Code 2.1.119?**

A: On the OpenTelemetry side, 2.1.119 added `tool_use_id` to two events, `tool_result` and `tool_decision`. The `tool_result` event also gained `tool_input_size_bytes`; that second field was added to `tool_result` only. For the status line, the JSON that Claude Code passes on stdin gained two values, `effort.level` and `thinking.enabled`. A status line script can read those from its input to show the effort level and whether thinking is enabled.